A developer at a property management firm copied Anthropic's sample loop for handling custom tool calls and is creating new sessions in which the agent keeps working while calls run. One tool reads lease dates, and another sends text messages to tenants. He wants to know whether the sample is enough.

The sample is the Claude Managed Agents "Reference: Custom Tool Loop" for Python and TypeScript, and it does work with async tools. It has one gap: it stores nothing about which calls were started or what they returned. Since several idle events can list the same call, even one in progress, that record has to be added unless the tools are safe to repeat. Reading a lease date twice is harmless, but a duplicate text is not. He saves each call's event ID before starting it and its result before sending it, in storage that outlives the client.